# Worked example: reading a memory version returned by Amazon Bedrock

Suppose you want to know who changed a memory in a memory store, using the Claude API beta on Amazon Bedrock. Each change to a memory adds exactly one memory version, whether it arrived through the API or through a memory tool, so the version for that change is the record to read.

The Retrieve a Memory Version endpoint needs two string path parameters. Set `memory_store_id` to the store holding the version, here `memstore_01Wf3kQ8tZxB2mVr7HcJ4aNd`, and set `memory_version_id` to the version, here `memver_011CZkZBJq5dWxk9fVLNcPht`. The example 200 response is:

```json
{
  "id": "memver_011CZkZBJq5dWxk9fVLNcPht",
  "content": null,
  "content_sha256": "ba7936d94c84d948a2232088f78228f175df6a8353b2d5bc9228eee5794a0024",
  "content_size_bytes": 28,
  "created_at": "2026-03-15T10:00:00Z",
  "created_by": {
    "session_id": "sesn_011CZkZAtmR3yMPDzynEDxu7",
    "session_thread_id": "sthr_011CZkZVWa6oJjw1rgXZpnBt",
    "tool_use_id": "sevt_011CZkZHLu7fYzm1hXNPeRjv",
    "type": "session_actor"
  },
  "memory_id": "mem_011CZkZ9X2dpNyB6YbtxvB6e",
  "memory_store_id": "memstore_01Wf3kQ8tZxB2mVr7HcJ4aNd",
  "operation": "created",
  "path": "/preferences/formatting.md",
  "redacted_at": null,
  "redacted_by": null,
  "type": "memory_version"
}
```

**What is this object?** `type` is `"memory_version"`, and `id` and `memory_store_id` match the two IDs in the request. `memory_id` names the memory, with the prefix `mem_`.

**What happened?** `operation` is `"created"`, `path` is `/preferences/formatting.md`, and `created_at` is `2026-03-15T10:00:00Z`. The response also reports `content_size_bytes` of 28 and a `content_sha256` value.

**Who did it?** `created_by` has the type `"session_actor"`. It lists a `session_id` (`sesn_...`), a `session_thread_id` (`sthr_...`) and a `tool_use_id` (`sevt_...`).

**Was it redacted?** `redacted_at` and `redacted_by` are both `null` for this version.